A founder is planning an app where users upload a photo of a metal part and receive a 3D model as a STEP file. His first idea is to give Claude a pile of tools and let it choose its own path. Then he notices that his whiteboard already shows the same path for every upload.

That makes this "Image to CAD" application a perfect scenario for a workflow, meaning a series of calls to Claude in predetermined steps. The developer has a good idea of exactly what to do when a user supplies an image file: have Claude describe the object, model it with CadQuery, render the model, then grade the rendering against the image. All of that is easy to write out in code as a predefined series. An agent is meant for cases where the task or its parameters are uncertain.